A site reliability engineer splits his day between a terminal and an editor, and he uses Claude in both. He has been treating them as two tools with two logins, and he plans to put his work account in the editor while leaving a personal account in the terminal.

That plan misreads how the login is stored. The Claude Code extension for VS Code and the Claude Code CLI, the command-line version of Claude Code, share one saved login. To see which account is in use, he types `/` in the prompt box of the extension's chat panel and selects **Status**. To change it, he selects **Switch account**, keeping in mind that the saved login he is changing is the one the CLI uses too.